In `initial_events`, exactly one `user.define_outcome` event turns the create call into everything an outcome-driven Claude Managed Agents session needs; there is no need to create the session first and send the event afterward. Two mistakes make the request return 400: including more than one `user.define_outcome` in the list, and sending a `user.define_outcome` that has no `rubric`.